**Create a Message Batch (Claude API)**

Create a Message Batch is the Claude API endpoint that sends a batch of Message creation requests. It is called with the `POST` method on the path `/v1/messages/batches`. The path carries no batch identifier, which sets it apart from the retrieve, cancel, delete and results endpoints, all of which include `{message_batch_id}`. A Message Batch, in this API, is the group of Message creation requests submitted together through this call.

```
POST /v1/messages/batches
```